**The `description` field of a Claude API tool**

`description` is the part of a tool definition that Claude reads when deciding whether to call that tool, a tool being a function you expose through the Claude API. It has to be specific. A vague description produces bad tool use, and it is the number one reason agents misfire or ignore tools that are available to them. A specific one states the action and the output:

```json
"description": "Look up a specific building code section by its identifier. Returns the full text of that code section."
```